**Q: Frameworks are nice, but I learn from examples. Is there a worked case in "AI Fluency for creative work"?**

There is. The Claude Academy course assembles its whole analytical flow around the work and workflows of one illustrator. The demonstration moves in order: first articulate the practice, next analyze the work using the course's lenses (the Creative Value Lens and the Production Lens), and then apply Delegation and Diligence, the two competencies used to decide when and how to bring in AI. The example shows the process landing at different outcomes for different pieces of work.